**Asked the legacy `usage_report/messages` endpoint for a month of daily data and got a week. Also, how hard can I poll it?**

In Anthropic's legacy Admin API reports, `GET /v1/organizations/usage_report/messages` and `GET /v1/organizations/cost_report`, `limit` is a count of time buckets. With daily buckets it defaults to 7, which explains your week.

| Bucket width | Default `limit` | Maximum |
| --- | --- | --- |
| `1d` | 7 | 31 |
| `1h` | 24 | 168 |
| `1m` | 60 | 1,440 |

Raise `limit` up to the maximum, and keep following `next_page` for as long as `has_more` is true. For repeated polling, stay near one poll per minute. Stepping through the pages of a result can go faster than that.